**I'm new to this story. What did Salesforce's move into AI involve, in broad terms?**

Anthropic's case study on Salesforce, originally published Oct 26 2026, describes the company as early to embrace AI and names three moves. First, Salesforce rebuilt how it develops software with Claude Code. Second, it extended Claude to teams beyond engineering. Third, it launched Agentforce to help organizations build, deploy, and govern trusted AI agents. The first two concern how Salesforce's own employees work, while Agentforce is aimed at helping organizations with their AI agents. The characterization of Salesforce as early to embrace AI is the case study's own.